**Q: My friend says there's a "Create Claude profile" option in the menu under my initials, but I don't have it. Is something broken?**

It may come down to eligibility. Claude profiles and usernames are in beta on Ultra plans. If you don't see the option to create a profile at claude.ai, or you see that your account can't choose a username right now, your plan may not support usernames. An organization you belong to may not support them either. If Claude asks you to switch to your personal account, switch and try again. Check where you're looking too, since profiles aren't available in Claude Mobile.